A research librarian, Joanna, runs a batch of broad searches across every connected app. Some come back with status `408` and, later in the run, others with `429`. She needs to know whether to simply resend them all.

The Glean API reference in the enterprise-search skill, from Anthropic's claude-tag-plugins repository, gives each status its own remedy. A `408` means the search timed out, so it should be retried with a narrower query or a datasource filter, which restricts the search to one source app:

```json
{
  "query": "vacation policy",
  "requestOptions": {"facetBucketSize": 10, "datasourceFilter": "confluence"}
}
```

The server-side limit can be set with the request's `timeoutMillis` field, and exceeding it produces the `408`.

A `429` means the caller is rate limited. For that status the reference says to back off and retry once, so Joanna waits before sending the request a single further time.